Every handler in a newsroom's fact-checking agent ends with the same helper, which returns a line such as "done" so that logs are easy to read. The developer is now adding the handlers for opening and closing browser tabs and plans to reuse it.

That helper doesn't fit those calls. In Claude's browser use tool (`browser_toolset_20260801`), a successful `new_tab`, `list_tabs`, `switch_tab` or `close_tab` call returns exactly one `browser_state` block, with no text and no image. The block is the application's full inventory of open tabs after the call, and the API renders the text Claude reads from it. After `close_tab` removes `tab-2`, the block might be:

```json
{
  "type": "browser_state",
  "tabs": [
    {
      "tab_id": "tab-1",
      "title": "Documentation",
      "url": "https://example.com/docs",
      "active": true
    }
  ]
}
```

On the input side, `close_tab` and `switch_tab` require `tab_id`, while `new_tab` and `list_tabs` take no input.